**How to Draft Section 8.3.3 with the clinical-trial-protocol Skill's Template**

These steps apply to `FDA-Clinical-Protocol-Template.md`, the NIH/FDA Phase 2 and 3 protocol template in the clinical-trial-protocol skill of Anthropic's anthropics/healthcare repository. Protocols produced with the skill are preliminary and do not constitute FDA or IRB determination or approval.

1. **Leave the parent heading empty.** "8.3.3 Classification of an Adverse Event" takes no text of its own. Write under its subheadings instead, among them 8.3.3.1 Severity of Event and 8.3.3.2 Relationship to Study Intervention.

2. **Choose a severity scale with the Medical Monitor.** Numerous toxicity tables exist and adapt to various designs, and the template says selection should happen in consultation with the study Medical Monitor. In 8.3.3.1, describe how severity is graded and state that the study clinician assesses all adverse events (AEs) with this protocol-defined system.

3. **Set the level of detail for relatedness.** Every AE has its relationship to the study intervention or to study participation assessed, at a specificity appropriate to the study design. Some protocols use a binary related/not related judgment, and others use a scale of relatedness. Describe the chosen method in 8.3.3.2.

4. **Name the assessor and the categories.** In the example text, the clinician who examines and evaluates the participant makes the assessment from temporal relationship and clinical judgment. It offers two alternatives: Related and Not Related, or the five categories Definitely Related, Probably Related, Potentially Related, Unlikely to be related and Not Related.

5. **Keep relatedness separate from reporting.** The clinician's view on whether the drug, biologic or device is linked to an AE is part of documentation. It plays no part in determining what is reported in the study. When it is doubtful whether an observation is an AE at all, the event should be reported.